**Q: I keep a personal skill in `~/.claude/skills/`, but it needs to call a helper script that lives in whichever repo I'm working on. How does a Claude Code skill refer to the project?**

Use `${CLAUDE_PROJECT_DIR}` in the skill's `SKILL.md`. Its value is usually the directory the session started in, so it lets you reference project-local scripts and files independent of where the skill itself is installed. For example:

```text
${CLAUDE_PROJECT_DIR}/.claude/hooks/helper.sh
```

A session started in a different repository usually makes the same line point at that repository's helper. Don't confuse it with `${CLAUDE_SKILL_DIR}`, which is the folder holding the skill's `SKILL.md` and is the right choice for files bundled with the skill rather than with the project.